Mei, a researcher, receives a replacement laptop, installs Claude Desktop, and signs in with the same work account. She expects last month's chats and the PDFs she uploaded to appear, and asks IT whether Anthropic can restore them.

Her organization manages Claude Desktop with the Enterprise Admin Console, and in that kind of deployment Anthropic doesn't store conversation history, projects, memory, or uploaded files. All of them stay on the device, which here means her old laptop. Taking them along calls for the procedure for moving a user to a new device.

Staying on the device doesn't mean the content never travels. Whatever Claude reads, such as an uploaded PDF, becomes part of the conversation, and the conversation goes to the organization's inference provider, the service that serves the model. How it is handled from there depends on the provider.